Auto-retry scoring that passes a case on either attempt should be disabled in a Claude cost-reduction eval. With this kind of scoring, a case is retried automatically and counts as a pass if the first or the second try succeeds. Turning it off is one of the wiring checks completed before believing the result of any arm, meaning a configuration under test, alongside recording the model id from the response and confirming usage fields per case.